**Claude Haiku 3.5: retirement status**

Claude Haiku 3.5 has been retired, and the earlier Claude Haiku 3 has been retired as well. The retirement covers three platforms: Amazon Bedrock, Claude Models on Google Cloud (Google managed), and the Claude API itself. Code that still names either model on one of these platforms has to move to another model. Claude Haiku 5.5 is the Haiku model to migrate to, and on the Claude API its model ID is `claude-haiku-5-5`.